Lena tests a Rust MCP client for a freight company and wants canned model replies from a small program on her laptop. So far she has edited the API address in the code before each test run and changed it back afterwards, sometimes forgetting.

The Rust client in the Model Context Protocol "Build an MCP client" tutorial (docs version 2026-07-28) makes the address configurable through the `ANTHROPIC_BASE_URL` environment variable, so the client can point at a local stand-in. Its `request_model` helper, which sends requests to Claude, picks the base URL this way:

```rust
let base_url =
    std::env::var("ANTHROPIC_BASE_URL").unwrap_or_else(|_| ANTHROPIC_API_BASE.to_string());
```

Lena sets the variable to her stand-in's address during tests. When it is unset, the client falls back to the `ANTHROPIC_API_BASE` constant. Either way, `/v1/messages` is appended to the base URL, so her stand-in must answer on that path.